**Writing `use` statements for Claude API errors in PHP**

Server trouble reaches PHP code as `GatewayTimeoutException` for 504 and `OverloadedException` for 529, with `InternalServerException` catching any 5xx. The 4xx range maps as follows: 429 to `RateLimitException`, 422 to `UnprocessableEntityException`, 413 to `ContentTooLargeException`, 409 to `ConflictException`, 404 to `NotFoundException`, 403 to `PermissionDeniedException`, 401 to `AuthenticationException` and 400 to `BadRequestException`. All of them are imported from `Anthropic\Core\Exceptions`. To handle a single error code, import its own class, noting that the spend-limit class has a shorter path.

```php
use Anthropic\Core\Exceptions\OverloadedException;
use Anthropic\Core\Exceptions\RateLimitException;
use Anthropic\EnforcedSpendLimitReachedException;
```